**Q: Am I remembering correctly that Finance documents in the applying-brand-guidelines example show negative numbers in parentheses? And what does Legal have to do?**

You remember correctly. The department-specific guidelines in the skill's sample REFERENCE.md, found in Anthropic's claude-cookbooks repository and written for the made-up Acme Corporation, tell Finance to put negative values in parentheses, as in ($1,234). Finance documents also always right-align numbers in tables and include data source citations.

Legal has three rules of its own. Its documents use numbered sections (1.0, 1.1, 1.2), include document control information, and get a "Confidential" watermark when needed.